**What `user_profile_required` tells you**

The Claude API answers with HTTP 400 and the code `user_profile_required` when a linked billing request sets `bill_to: "user_profile"` in `billing_policy` but omits the `anthropic-user-profile-id` header. Linked billing is a Claude Platform beta that charges a customer's own Claude organization for requests from your app. Add the header and resend:

```
anthropic-user-profile-id: <customer's user profile ID>
```

The header isn't needed when the request authenticates with the customer's access token.